**The installer saw nothing, but Team members did**

A person rolls out your Claude connector to an entire Team organization and is offered no sign-up, yet colleagues are offered it on their first connection. That is expected in the beta. Other organization setups remove the offer: admin-managed sign-in to the connector, and membership in a Claude Enterprise organization, although the connector's test page can still show it to Enterprise accounts. The offer in question is the **Continue with Claude** dialog box.